# Decision guide: uninstalling the Claude Science desktop app on Windows, with or without `--purge`

The Claude Science desktop app has closed; standalone access ended on December 16, 2026 (January 8, 2027 for Enterprise). Since it is no longer offered for download, you can't download it to install again after removing it.

Whichever route you take, first right-click the Claude Science icon in the taskbar's notification area and choose **Quit Claude Science**. The uninstaller won't run while the app is running.

**Do you want to keep your projects, artifacts, and conversation history?**

*Yes.* Uninstall **Claude Science** from Windows **Settings** under **Apps > Installed apps**, or run the command below. Either way the data folder stays, and your work remains on the computer until you delete that folder.

```
claude-science uninstall
```

*No.* Adding `--purge` removes the app and permanently deletes that work, along with everything else in the same folder, your own files included. Nothing goes to the Recycle Bin. Add your work to Claude at claude.ai/move-claude-science beforehand if you want it there.

**If you are purging, which version do you have?**

```
claude-science --version
```

| Version | Confirmation | Deleted | Kept |
|---|---|---|---|
| 0.1.73 and later | Lists what it deletes and asks you to type `yes` | `%USERPROFILE%\.claude-science`, with your sign-in, environments, and any projects from before you set another data location | A data location outside that folder |
| 0.1.72 and earlier | None | The folder shown under **Settings > Storage > Data location** | `%USERPROFILE%\.claude-science`, if **Data location** shows another folder |

Run `claude-science uninstall --purge` only after you know which row applies. When you are unsure whether you still need something, leave out `--purge`.